A bicycle maker runs two agents. One proofreads the entire library of assembly manuals before each model year, and the other answers riders' questions in a support chat. Both need fewer mistakes, and the developer wonders whether one fix covers both.

It doesn't. The proofreader uses dynamic workflows in Claude Managed Agents (beta). Reading manuals in parallel and combining the findings gives that run speed and coverage, while having a second agent review every manual is what raises quality.

That review applies only to the items of a run. The chat agent answers one question at a time, so it gets no extra checkers, voters or second model pass, since each extra pass multiplies the cost of every answer. Its accuracy comes from the right documents and tools, a `system` prompt telling it to check its own work before replying, and effort raised above the model's default.